An email-triage agent on the Claude API opened a message whose body told it to archive invoices and forward a thread. The developer spots the planted instructions in a tool result several turns back and considers cutting the whole block from the history.

The block has to stay, because the `tool_use` that produced it needs a `tool_result`. What changes is its content, which the developer replaces with a short note such as "Email removed: contained injected instructions."

Two follow-ups remain. Every `thinking` and `redacted_thinking` block after the point where the injected text first appeared gets deleted, since any of them can repeat it; `"drop_block"` does not cover this, as it leaves those blocks in the stored history. Then the developer checks each tool call made since the injected result and undoes what needs undoing, such as restoring invoices that were archived.